At noon an architecture firm's developer gives its Claude cost-estimating assistant a new tool. By one o'clock three behaviors are visible: the morning's hospital estimate still lacks the tool, a fresh request has it, and a batch job started at 12:30 lacks it too.

All three are expected in Claude Managed Agents (beta). The assistant is an agent, a saved config, and each estimate is a session, a run pinned to one agent version at creation. The noon update through `POST /v1/agents/{id}` changed the agent and bumped its version.

- The hospital session was already running, so it keeps its pinned version.
- The fresh request passed `agent: "agent_abc123"`, so it got the latest version.
- The batch job passed `{type: "agent", id, version}` with the earlier version, and that explicit pin holds for new sessions too.